**`managedSettings` and a host-supplied `modelPricing` table**

The SDK `managedSettings` option lets a host application provide its own `modelPricing` table, the rates Claude Code uses to report spend in place of list price. This is open to a host that embeds Claude Code and sets `CLAUDE_CODE_PROVIDER_MANAGED_BY_HOST`. Two conditions limit it: Claude Code uses the host's table only when no managed source sets `modelPricing`, and only in Claude Code v2.1.246 or later.